# The Marketing plugin in Claude Cowork

Claude Academy includes a Marketing use case called "Repurpose content across channels." It is listed as a 10-minute task in Claude Cowork, and it turns a single webinar into a blog post, a LinkedIn thread, and short social posts, each written in the brand's voice. Its setup begins by suggesting the Marketing plugin.

The Marketing plugin holds skills for content and campaign work. Its scope covers creating content, planning campaigns, analyzing performance across marketing channels, keeping brand voice consistent, tracking competitors, and reporting on what is working. A user describes the task, and the relevant skill runs.

Three of the plugin's skills show its range:

- `/draft-content` writes drafts of blog posts, social media, email newsletters, landing pages, press releases, and case studies. The drafts come with channel-specific formatting and SEO recommendations.
- `/brand-review` checks content against a brand's voice, its style guide, and its messaging pillars.
- `/campaign-plan` produces a full campaign brief. The brief contains objectives, audience, messaging, channel strategy, a content calendar, and success metrics.

For webinar repurposing, the plugin is optional. In an organization where an admin manages plugins, the Marketing plugin may not be available yet. A user in that position skips the plugin step and continues, because the repurposing prompt works without it.